**Working in German, French, or Portuguese**

Anyone translating to or from German, French, or Portuguese is working in languages that Anthropic's Claude handles especially well. The three are examples of its stronger non-English languages rather than a complete list. English remains its best language because of its training data, and translation success differs across the dozen-plus languages it knows.